**Q: Is Anthropic's Compliance API the only way for an investment firm to keep a record of what staff ask Claude?**

It's one of two routes. Anthropic's guide "The AI investment firm" says the firm captures prompts and responses in its compliance archive, and it can do so through its cloud logging or through Anthropic's Compliance API. The Compliance API comes with a condition: it is available on Enterprise plans. The guide calls for capturing both sides of the exchange, the prompts and the responses. It counts having a record of AI use among the outcomes of bringing Claude into compliance and legal work.